`environments().delete(...)` and `environments().archive(...)`, both under `client.beta()` in the Anthropic Java SDK, differ in how they treat sessions of Claude Managed Agents (beta). Delete works only if no sessions reference the environment. Archive turns the environment read-only, and sessions that already exist keep going. Each call takes the environment's ID.

```java
// Read-only from now on; existing sessions continue
client.beta().environments().archive(environment.id());

// Only if no sessions reference it
client.beta().environments().delete(environment.id());
```